**Q: Tomorrow Health is one of the healthcare companies on Anthropic's site. I assumed they use Claude to run things inside hospitals. Is that their focus?**

No, the focus is care outside the hospital. Vijay Kedar, Founder and CEO of Tomorrow Health, says on Anthropic's healthcare solutions page that home-based care "is becoming the center of gravity in healthcare but the infrastructure was never built for it." According to Kedar, Tomorrow Health's frontier AI, which is powered by Claude, reimagines how care is coordinated, governed and delivered beyond hospital walls. He describes it as turning fragmented processes into intelligent systems that can scale with patients' needs.